Last quarter, an engineer at a cinema chain built custom container images so that the link between claude.ai and a showtimes MCP server could work with the network's forward proxy. A newer release has just been verified, and the old images are still on hand.

They can't be reused. In a Claude Enterprise MCP tunnel deployment, images built for a forward proxy on a release other than the verified one have to be built again on the verified release.

Order matters as well. On a network with a forward proxy, that proxy is set up before the Docker Compose install, with two exceptions. The step is skipped if it was already done for this install. It is also skipped under "Add a host," the procedure for one more host beside a running install, which copies the first host's files.